**Q: Working on SDK support for an API feature that hasn't shipped yet. Which branch, and how do I rebase?**

A: Under the rules that the Claude SDKs and the CLI share, listed in the anthropic-sdk-rust CLAUDE.md, an unreleased API feature has its own branch, and hand-written work for that feature targets it. Those branches get force-pushed, so contributors rebase with this command:

```sh
git rebase --onto <new-base> <old-base-sha>
```

Here `<new-base>` is the feature branch as it now stands, and `<old-base-sha>` is the commit your work was previously based on.